Reviewing a pull request for a karaoke playlist bot, a teammate asks where the conversation lives now that requests send only the newest messages, and whether the change touches the other Claude features the bot calls. The pull request adopts message threads, the Messages API beta enabled by the `thread` field and the `message-threads-2026-08-12` header. The API holds each thread in memory, encrypted under a server-managed key, and never writes it to durable storage. A thread expires 5 minutes after its last request and is deleted no more than 1 hour after its last use. Message threads are not ZDR (zero data retention) eligible, but using them does not affect the use of other ZDR eligible features. Because a thread is best-effort and short-lived, the bot still stores its own copy of each conversation for replay.